# Design note: adopting automatic resuming in an SDK service

This note covers a service that enables Resumable Messages, the Claude API beta (header `resumption-2026-10-08`) for continuing a paused turn from a resumption token, and lets the SDK resume turns automatically.

**Deployment targets.** The beta is offered on the Claude API, Amazon Bedrock, Claude Platform on AWS, Microsoft Foundry, and both the Anthropic managed and Google managed forms of Claude Models on Google Cloud. A bedrock-runtime deployment has to call InvokeModel, because Converse is unsupported. Bedrock in AWS GovCloud does not have the feature.

**Model allowlist.** Configuration may name `claude-opus-5-6`, `claude-opus-5-5`, `claude-opus-5`, `claude-opus-4-8`, `claude-sonnet-5-6`, `claude-sonnet-5-5`, `claude-sonnet-5`, `claude-haiku-5-5`, `claude-fable-5-2`, `claude-fable-5-1`, `claude-fable-5`, `claude-mythos-5-2`, `claude-mythos-5-1` or `claude-mythos-5`.

**Usage accounting.** Under automatic resuming, `usage` reports the total for the turn, so the service can log it once per turn. The exception is a turn served by more than one model. There `usage` reflects only the last model, and `usage.iterations` is the field that covers all of them. The metering code should read `usage.iterations` in that case.

**Result handling.** A returned turn is not necessarily finished. When the turn hits the service's limit or no token is available, the SDK hands it over in its current state. Handlers must tolerate an empty `content` and look in `incomplete_content` for an unfinished block.

**Failure handling.** If one of the resuming requests fails, the caller receives that error without a token. Retry logic therefore restarts the turn from its beginning.